A registry mirror of your own is an accepted alternative to `us-docker.pkg.dev` for the Claude Enterprise MCP tunnel stack. During an install or upgrade, Helm, cluster nodes, and Docker make outbound connections on 443 TCP to one of those two destinations. When you use a mirror, allow that outbound traffic to the mirror. The substitution is listed for Helm, cluster nodes, and Docker. Verification with cosign has its own destinations, `us-docker.pkg.dev` and `tuf-repo-cdn.sigstore.dev`.